**How credentials move in a Claude Tag AWS role connection**

When an IAM role is connected to Claude Tag, two kinds of traffic reach AWS: the sign-in that obtains temporary credentials, and the requests that use them.

The sign-in exchanges a short-lived identity token for the role's credentials. It travels to the AWS Security Token Service (STS) from Anthropic's side, so the connection's **Allowed hosts** list needs no entry for it. Claude uses the US East (N. Virginia) endpoint, `sts.us-east-1.amazonaws.com`, and can retry at the global `sts.amazonaws.com` when the first endpoint refuses or doesn't respond. One sign-in can therefore leave two records. CloudTrail logs them as `AssumeRoleWithWebIdentity` events whose identity provider names `identity.anthropic.com/agents`. They take a few minutes to appear, in the US East (N. Virginia) region or a multi-region trail. The role session name on an event is an opaque ID for the Claude session that signed in.

The working requests come from `curl`, an AWS SDK, or the AWS CLI, the same tools used with a stored AWS SigV4 credential. Agent Proxy, which sits at the network boundary, signs each request with the role's temporary credentials, and the sandbox never holds them. Not every tool works through the connection; Docker with Amazon ECR is one that doesn't.

The credentials last 1 hour, and Claude may reuse them for most of that hour across threads in the same channel. Many requests can thus share one sign-in event. When AWS keeps returning 403, Claude signs in again within about five minutes.

One configuration can put credentials in the sandbox. If `sts.amazonaws.com` stays in **Allowed hosts** and the role may assume another role, the credentials that AWS returns for that second role are readable there.